Every test question Ingrid writes for her engineering team's bug tracker gets solved in a single search. She wants questions that make a language model work harder.

The sample good questions in the MCP Server Evaluation Guide, in Anthropic's mcp-builder skill (anthropics/skills repository), show how. One describes a project by purpose, "initiative focused on improving customer onboarding", instead of by name. Another requires several searches and a comparison of forks before the final language lookup. The issue tracker sample combines more techniques:

```xml
<qa_pair>
   <question>Among all bugs reported in January 2024 that were marked as critical priority, which assignee resolved the highest percentage of their assigned bugs within 48 hours? Provide the assignee's username.</question>
   <answer>alex_eng</answer>
</qa_pair>
```

It filters by date, priority and status, groups by assignee and calculates resolution rates, interprets timestamps for the 48-hour window, and tests pagination over potentially many bugs.